**"Can view" versus "Can edit" in a shared Claude project**

*If I give someone view access to my Claude project, they can only look at it and can't actually talk to Claude there, correct?*

Not quite: viewers can chat. Shared projects on Claude Team and Enterprise plans have two permission levels. A member with "Can view" sees the project's contents, knowledge, and instructions and is able to chat within the project, but cannot edit it. A member with "Can edit" may change the project instructions and knowledge, update member settings, and actively contribute. Choose "Can view" for a colleague who should use the project as it stands, and "Can edit" for one who should help maintain it.